**Choosing a report type in the people-report skill**

The people-report skill in Anthropic's human-resources plugin (knowledge-work-plugins repository) offers four report types. The task in front of you determines which to request.

**Leadership wants a headcount snapshot.** Choose Headcount, which shows the current organization by team, location, level, and tenure.

**You need turnover trends by team.** Choose Attrition. It covers voluntary and involuntary turnover, team breakdowns, and trends.

**You are preparing diversity representation metrics.** Choose Diversity, which reports representation by level, team, and pipeline. The skill's diversity metrics are representation by level, team, and function; pipeline diversity, meaning the hiring funnel by demographic; promotion rates by group; and pay equity analysis.

**You are assessing span of control and flight risk across the organization.** Choose Org Health, which also covers management layers and team sizes.

Once the type is settled, consider the data. The skill accepts either an uploaded CSV or a description of your data. Among the fields it calls helpful, most come without conditions: employee name or ID, department, team, title, level, location, start date, and manager. Three are conditional. End date is included if applicable, compensation if relevant, and demographics are for diversity reports, if available. Someone requesting a Diversity report would therefore add demographics where they exist, while the skill does not list that field for the other three types.